A `null` that becomes a number on a second pull can be the expected result of a November 23, 2026 fix in the Claude Enterprise Analytics API. Connector users had been omitted in chats reached by the session counting change, and the fix restored most of them for most organizations, which can also raise existing values. Only data from November 19, 2026 (UTC) onward was corrected. The fields involved are `managed_auth_distinct_user_count` and `individual_auth_distinct_user_count` in the Get Connector Usage endpoint.